A point-in-time balance report in TRES Finance can be built in two ways. One reconstructs balances at a chosen date through `balanceDate: DateTime` (the Time Capsule path, where `RAW_BALANCES` plus `balanceDate` gets promoted to `HISTORICAL_BALANCE`). The other reads a particular commit snapshot through `commitId: UUID`. Passing neither returns current balances. Both are arguments of the `organizationBalance` query, according to the tres-report-create skill in the TRES Finance plugin for Claude Code.